**Tidying the session list can remove work on the server**

A bioinformatics group's administrator wrote two scripts on the shared server: one prepares a working folder for each remote Claude session, and one clears it away. Researchers mount a data disk inside those folders and often leave changes uncommitted.

The scripts are the host's `WorktreeCreate` and `WorktreeRemove` hooks. On third-party (3P) installs without the Admin Console, Claude Desktop v19.28495.1 (2026-12-15) changed what deleting an SSH session does. After the person confirms, the host's `WorktreeRemove` hook runs on the folders that its `WorktreeCreate` hook made.

That hook can delete uncommitted work in those folders and the files of a disk mounted there. The administrator should check what the `WorktreeRemove` hook does before computers update, with particular attention to the mounted disk.